A research lab's systems administrator knows only the codes that Slack shows for his workspace and for one channel in it. He wants Terraform to pick out exactly that channel's Claude setup.

The `anthropic_beta_claude_tag_slack_channel` data source in the Anthropic Terraform provider (public beta) accepts both codes through `find_one_by`:

```hcl
data "anthropic_beta_claude_tag_slack_channel" "lab" {
  find_one_by = {
    slack_workspace_id = "T0123ABCD"
    slack_channel_id   = "C0456EFGH"
  }
}
```

The optional `slack_channel_id` is Slack's identifier for one channel of that workspace, the value in the channel object's `slack.channel_id`. It is not the channel object's `id`, which starts with `slch_`. When he supplies it, `data` holds that channel alone. If the channel has not been set up for Claude Tag, `data` holds nothing, so an empty result tells him the channel is not set up.